A designer has left an architecture firm, and the developer who maintains the firm's offboarding tool wants to see which Claude add-ons that person made. His first idea is to download the whole inventory and sift through it.

The Plugins API, available to Claude Enterprise organizations only, does the narrowing on `GET /v1/organizations/plugins`. Passing the person's `user_`-prefixed ID as `owner_user_id` finds their plugins, and this still works after they leave the organization.

The other filters are `owner_type` (`organization` or `user`), `marketplace_id`, and four time bounds that take RFC 3339 timestamps: `created_at[gte]`, `created_at[gt]`, `created_at[lte]`, and `created_at[lt]`. Several filters together combine with AND.

His tool should be careful with empty results. An `owner_user_id` or `marketplace_id` that matches nothing in the organization yields an empty page and no error, so a mistyped ID can look like a member with no plugins.